An operations analyst at a game studio is filling in an inventory sheet for an agent whose folder of skills is not a mounted storage bucket. The sheet has columns for region and bucket address, and she wonders what belongs there.

For this kind of folder, only one value is documented. The `anthropic_beta_bedrock_agent` data source, part of the Anthropic Terraform provider in public beta, reads a Managed Agents agent on Amazon Bedrock. Under its `skills` list, `skills.sandbox_path` has a single read-only string field, `path`, which is the absolute path of the skills folder. Region and bucket address belong to the other nested attribute, `s3_mount`, as `region` and `s3_uri`. She records `path` and leaves those columns empty.

```hcl
data "anthropic_beta_bedrock_agent" "levels" {
  agent_id = var.agent_id
}

output "sandbox_folders" {
  value = [for s in data.anthropic_beta_bedrock_agent.levels.skills : s.sandbox_path]
}
```